Per-member overrides in Claude Enterprise are individual spend limits meant for specific exceptions. An analyst who runs a heavy monthly data analysis job with Claude Code is a typical case: an override covers that need while the group cap, the limit all members of the analyst's group inherit, stays where it is. A list of overrides that keeps growing is a signal that those members need their own group, not a longer exception list.